Hannah runs support operations at a company on a Claude Enterprise plan. Her ticket-triage plugin is meant for 40 agents, and adding each one by email address is tedious when the agents already belong to one user group.

On Enterprise, a plugin's **Share** dialog can accept a user group, provided that an Owner has turned on **Share with groups**. Where that setting is on, Hannah opens her plugin, selects **Share**, adds the group and confirms. If it's off, turning it on is an Owner's job.

There is one consequence to tell the agents about. Anything that reaches a person only through a user group stays turned off until that person turns it on. Each agent who got the plugin only through the group has to open it and turn it on before using it.